# Worked example: piloting Claude Code against a broker-based gateway

Priya administers an organization that has a parent organization and manages Claude Code in the terminal from the Enterprise Admin Console. Its LLM gateway connection uses the sign-in flow `broker`, so Claude Desktop signs in to Microsoft Entra ID through the operating system's identity broker. She wants the platform team to try Claude Code's browser sign-in before anyone else.

She copies the client ID from the **Connection** page, finds the matching Entra app registration, and tries to add `http://127.0.0.1/gateway-sign-in/callback` under **Mobile and desktop applications**. The portal refuses the address, so she puts it in the app manifest as a redirect URI for a public client (mobile and desktop). Had her **Redirect host** been `localhost`, she would have registered the `localhost` form.

Priya decides to store no refresh token. On the **Connection** page she fills in **Scopes** without `offline_access`, and because **Bearer token** is **Access token**, she also turns off **Append offline_access**. She notes two consequences: **Scopes** affects Claude Desktop too, and developers must sign in again whenever the token expires.

In the **Claude Code** section of the platform team's group policy, she turns on **Allow sign-in from Claude Code in terminals and IDEs** and **Allow Claude Code to sign in with the browser instead of the Entra broker**.

A signed-in developer starts Claude Code and finds that the gateway has replaced his provider settings and `apiKeyHelper`. His prompts are refused until he approves the gateway's address and signs in with `/login`.

For the wider rollout, Priya opens **Organization settings > Products > Claude Code**, turns on the first switch, which reveals the second, turns that on, and clicks **Save changes**.